`read:org_audit` has a fixed boundary on an Enterprise Admin API key. Its coverage consists of read access to Admin API user management, the Compliance API, the Plugins API, the Connectors API (in beta) and the IP allowlist (in beta). The other APIs that such keys can use lie outside it. The Spend Limits API and the analytics APIs are two examples, and they have their own read scopes, `read:spend_limits` and `read:analytics`.